**Q: I'm new to the Zoom Video SDK on Linux. How does a C++ bot find out that it joined a session or that someone else arrived?**

It subclasses the SDK's delegate interface, a class of virtual callback methods for session events. The "Session Join Pattern" example in the Zoom plugin, a partner-built Claude plugin in the anthropics/knowledge-work-plugins repository, does this in a header named BotDelegate.h:

```cpp
class BotDelegate : public IZoomVideoSDKDelegate {
public:
    virtual void onSessionJoin() override;
    virtual void onUserJoin(IZoomVideoSDKUserHelper* pUserHelper,
                           IVideoSDKVector<IZoomVideoSDKUser*>* userList) override;
```

`BotDelegate` inherits publicly from `IZoomVideoSDKDelegate` and receives Zoom Video SDK session callbacks by overriding those virtual methods. The header declares the handlers, and BotDelegate.cpp holds the bodies for handlers such as `onSessionJoin()`.